**How a Specialist Prompt Determined an Answer's Structure**

An answer to a customer's bulk data export question opened with the line "Technical Support Response:", walked through ten numbered steps, listed system requirements, offered workarounds for timeouts and failed downloads, and closed by explaining how to escalate. Each of those parts matched a guideline in the prompt the ticket had been routed to. That prompt was the "technical" route, one of four specialist prompts in the customer support routing example of the Claude Cookbook notebook "Basic workflows," published December 19, 2024. In that example, the route an LLM selects for a ticket decides which format the reply takes.